To keep a preview deployment job away from unreviewed upgrades, Gareth long ago gave it this condition in his GitHub Actions workflow:

```text
github.actor != 'dependabot[bot]'
```

He now plans to list Dependabot for PR Steward, the Claude service that can start by itself and attempt a fix when a check fails on a listed bot's pull request. His condition no longer guarantees a skip.

PR Steward's pushes can trigger GitHub Actions workflows, and so can the labels that it adds and removes. Those workflows can then run the updated dependency from the bot's pull request. A job that is skipped for any listed bot with a condition on `github.actor` can run when PR Steward triggers the workflow.

Before adding the bot to `.claude/skills/steward/SKILL.md`, Gareth finds each job with such a condition and checks what that job can reach.